# Design note: delivering AWS credential keys to Claude Desktop on 3P

**Question.** Administrators can give Claude Desktop on 3P its Amazon Bedrock settings through an MDM profile, the local configuration file, the Enterprise Admin Console or a bootstrap server, which delivers values to the app. Which channel applies the AWS credential settings without asking the user?

**Keys in scope.** All four are strings, and all four are marked consent required.

| Key | Purpose | Since |
| - | - | - |
| `inferenceBedrockSsoRoleName` | IAM Identity Center permission set that lets users run Claude in the account from `inferenceBedrockSsoAccountId` | 1.6259.0 |
| `inferenceBedrockProfile` | AWS named profile for inference credentials | 1.2581.0 |
| `inferenceBedrockAwsDir` | Folder with the AWS config and credentials files | 1.2581.0 |
| `inferenceBedrockAwsCliPath` | Absolute path of the `aws` executable; PATH is searched when unset | 1.13576.0 |

**Behavior by channel.**

* An MDM profile, the local configuration file and the Enterprise Admin Console each apply these values with no approval.
* A bootstrap server's value waits for the user's approval before it applies.
* The wait is skipped when machine-scoped device management set the bootstrap server's address.
* `trustBootstrapDelivery` overrides that default.

**Consequences.** A group that uses in-app AWS sign-in gets a role name such as `BedrockInference`, while a developer group on the AWS CLI gets a profile name such as `claude-desktop`. If a bootstrap server delivers either value and machine-scoped device management did not set its address, users must approve the value by default. The same holds for a custom CLI path.

**Decision.** Put these keys in the MDM profile where one is deployed. Where a bootstrap server delivers them, set the server's address through machine-scoped device management so that the values apply without approval.